A company that sells a contract-drafting tool gets a worried message from a customer: the finance lead who approved the billing link is leaving next week, and the customer wants to know whether someone must redo it. The tool's developer had been planning to track each approver and prompt for a fresh approval when that person departs.

That work is unnecessary. With Linked billing, a beta feature of Claude Platform OAuth on the Claude API, a customer approves an app so that the app's usage is billed to the customer's own Claude organization. The resulting connection belongs to that whole organization. It is not tied to the individual who clicked **Link and authorize**, so it stays in place after that person leaves. Any member with the Admin or Billing role can go on managing it from the Linked platforms page in the customer's Claude Console.